`CLAUDE_CODE_IDE_SKIP_AUTO_INSTALL` is an environment variable that Claude Code treats as a per-session override for installing the Claude Code IDE extension. Set it to `1` and Claude Code skips the install for one session, even when the `autoInstallIdeExtension` key in `~/.claude.json` is `true`, which is that key's default.

```bash
CLAUDE_CODE_IDE_SKIP_AUTO_INSTALL=1 claude
```